Converting a key-based cURL request for the Claude Messages API into one that uses an `ant` CLI sign-in means swapping a single header. Drop the `x-api-key` line, leave the content type and the `2026-10-21` version header alone, and send the sign-in's access token as a bearer token:

```bash
curl https://api.anthropic.com/v1/messages \
  -H "content-type: application/json" \
  -H "Authorization: Bearer $(ant auth print-credentials --access-token)" \
  -H "anthropic-version: 2026-10-21" \
  -d '{
    "model": "claude-opus-5-6",
    "max_tokens": 1000,
    "messages": [
      {"role": "user", "content": "List three uses for baking soda."}
    ]
  }'
```

After `ant auth login`, the command that supplies the token is `ant auth print-credentials --access-token`.